**Q: In claude-code-playground, does each `settings.json` example come with its own explanation?**

Yes. Within the `claude-code/settings/` directory of the anthropics/claude-code-playground repository on GitHub, the layout is one folder per example, and each folder has a README explaining the choices made in that example's Claude Code `settings.json` file or fragment. Those READMEs are based on a template kept in the repository at `_template/README.md`, which is the same template that every entry under `claude-code/` follows. To understand why an example is configured the way it is, open that example's folder and read its README. The examples are personal setups shared as-is, not recommendations.